**Issue tools in the Linear connector for Claude**

The Linear connector for Claude, listed in the Claude marketplace, includes five tools for issues in Linear: `get_issue`, `list_issues`, `create_issue`, `update_issue` and `list_my_issues`. Three further tools deal with the statuses and labels of issues. Statuses are handled by `list_issue_statuses` and `get_issue_status`, and labels by `list_issue_labels`. These eight are among the 22 tools that the connector's listing names.